Attaching drug data and a template is only part of the setup for protocol drafting with Claude. A team also needs code execution and web search, since the skill that handles the drafting depends on both, and it should read that skill's README section ahead of first use. The two required additions are the sample Clinical Trial Protocol skill and, for searching ClinicalTrials.gov, the Clinical Trials connector.